Teams that want to run commercial credit decisions and portfolio risk workflows through AI, using D&B data and analytics, can find a listing for that purpose in the Claude marketplace. Its name is D&B Finance Analytics, and it covers three areas of work: AI-powered credit decisioning, portfolio monitoring and risk management. Anyone adding it to Claude needs to hold a D&B Finance Analytics license.